No second model steps in automatically after a Claude API request is declined. The response arrives with `StopReason` equal to `"refusal"` and nothing further happens, since refusal fallbacks are opt-in. A C# developer using Anthropic's SDK who wants another model to take over can configure that per request or per client. Per client, the tool is `BetaRefusalFallbackHandler`, though `claude-sonnet-5-5` requests containing `between_tools` are excluded from it. Per request, on the Claude API or Claude Models on Google Cloud (Anthropic managed), it is the server-side beta parameter `Fallbacks`.